**Questions and answers: looking up plugin installs and invocations with the Claude API**

*Which Claude API endpoint reports how an organization's plugins are being used?*

The endpoint is named Get Plugin Usage, and it belongs to the organization analytics API.

*What request does a client send?*

A client sends an HTTP `GET` request to the plugins path under organization analytics:

```
GET /v1/organizations/analytics/plugins
```

*Does the endpoint cover installs or invocations?*

It covers both. Get Plugin Usage returns install usage and invocation usage, so the same endpoint serves someone interested in plugin installs and someone interested in plugins being invoked.

*How is the data organized?*

The data is per plugin. An analyst who wants to compare the installs and invocations of one plugin with those of another can use this breakdown.

*What span of time does the data describe?*

Get Plugin Usage reports on a given day.

*Will all of the results arrive together?*

Not necessarily, because Get Plugin Usage comes with pagination, the practice of splitting a set of results into successive pages. A client that needs the complete per-plugin picture for a day should be prepared to read more than one page from `/v1/organizations/analytics/plugins`.